**Q: I've used other APIs for years but I'm new to Anthropic's Python SDK. Which call actually talks to Claude, and what's the minimum I have to pass?**

The core function is `client.messages.create()`, where `client` is an `Anthropic()` instance. It requires three parameters. `model` names the Claude model to use, `max_tokens` sets a safety limit on response length, and `messages` carries the conversation history that you are sending to Claude.

```python
from anthropic import Anthropic

client = Anthropic()

message = client.messages.create(
    model="claude-haiku-4-5",
    max_tokens=1000,
    messages=[{"role": "user", "content": "What is a qubit?"}]
)
```

This example follows the setup of the Claude Academy course "Building with the Claude API": `claude-haiku-4-5` with the `anthropic<1` package. All three arguments belong in each call, `max_tokens` included.